**`client.beta.sessions.retrieve(...).usage` and the session total**

`client.beta.sessions.retrieve` returns a Managed Agents session, and its `usage.list_cost` is the total cost of that session at public list rates. Because the server computes the number, an application has no rate table to keep in sync for the headline bill. The call belongs to the beta namespace of the Python SDK, and the `amount` is an integer string in cents.

```python
session_usage = client.beta.sessions.retrieve(session_id, betas=BETAS).usage
total = float(session_usage.list_cost.amount) / 100
print(f"total cost: ${total:.2f}")
```